**Q: If I disable Computer access in a Claude Enterprise custom role, does that block Claude Desktop and Claude Code remote control from touching the member's machine too?**

It blocks neither. Computer access lets members reach their computer's files, apps, and browser from scheduled tasks, Claude on the web, or Claude Mobile. It also applies to chats in the new unified Claude experience (chat and Cowork combined) that connect to a user's computer.

Sessions run from Claude Desktop on that same computer aren't affected by this setting. Claude Code remote control, which controls Claude Code sessions running on a member's own computer from claude.ai/code or Claude Mobile, is a separate capability and isn't affected either. To restrict it, turn it off under Claude Code on the role's Capabilities tab.